**Does removing Google Cloud access turn off a scheduled agent?**

*A teammate set up a scheduled deployment in Claude Managed Agents and is moving to another project. We're on Claude Models on Google Cloud (Anthropic managed). I figured that once we revoke their Google Cloud access, the schedule ends too. Right?*

It doesn't end. On this platform, where Managed Agents is in beta, a scheduled deployment is not stopped by revoking Google Cloud access. You need to act on the deployment itself, and there are two options.

Pausing the deployment prevents new scheduled runs while still permitting manual runs. Archiving it ends the schedule permanently. In both cases, sessions that are already running continue, so send `user.interrupt` to each session that you also want to halt.